Marketing spend at a travel company came in well above plan, and the chief financial officer wants the planning analyst to explain why in words as well as numbers. The analyst turns to the variance-analysis skill in the Finance plugin for Claude. The skill decomposes financial variances into drivers, the separate causes behind a difference, and adds narrative explanations and waterfall analysis. It is used for budget vs. actual comparisons, period-over-period changes, and revenue or expense variances. The overspend is both a budget vs. actual question and an expense variance, so it falls within the skill's stated uses. The narrative supplies the written explanation the CFO requested. The plugin's listing warns that qualified financial professionals should review all outputs before use in reporting or filings.